**First morning with a new seat**

Lena, a site reliability engineer, gets a message that her Claude Enterprise seat now includes Claude Code. She has a MacBook, and her teammate works in WSL on a Windows laptop. Neither has the tool yet.

Installation comes before connecting to the enterprise account. On macOS, Linux, or WSL, the command is the same:

```bash
curl -fsSL https://claude.ai/install.sh | bash
```

Windows users working in PowerShell run a different one:

```powershell
irm https://claude.ai/install.ps1 | iex
```

Once it's installed, Lena types `claude` in her terminal, chooses "Claude account with subscription" as the login method, and authenticates through Enterprise single sign-on (SSO) with her corporate credentials. Her seat subscription is linked to Claude Code automatically when authentication succeeds.